**Third-party interactions (category 5)**

Third-party interactions is category 5 of the launch review framework in Anthropic's product-legal plugin, and it asks "New vendor, partner, or integration?" The reviewer checks whether a contract exists, whether there is a data processing agreement (DPA) if data flows, and whether the third party's failure in uptime or security becomes the company's problem. With no new external parties, the category is auto-skipped. Its common findings are a new vendor without a DPA, an integration partner with different data practices, and an API dependency without an SLA (service level agreement).